The Claude desktop app puts Claude on a Mac, Windows, or Linux computer, with Linux support in beta. Installed there, Claude can open from any app with a shortcut, work in more of a person's apps and websites, and directly read, edit, or save files in local folders, which lets it carry a task further from start to finish. Conversations, projects, memory, skills, uploads, voice, and connectors for email, calendar, Slack, and Drive work the same in the desktop app as they do on the web and on a phone.